# How permission modes govern Code Mode in Claude Code

In Code Mode, an experimental and off-by-default feature of Claude Code, Claude carries out a task by writing JavaScript that makes tool calls such as Bash, Read, or Edit. The session's permission mode determines two things: how that code is checked, and whether you can talk to Claude while the code runs.

Auto mode and `bypassPermissions` mode let code run from its first line to its last without a permission prompt. Even so, certain calls still prompt, including the actions that no mode auto-approves.

Auto mode relies on a classifier, and in Code Mode the classifier's unit of review is the piece of code. It reviews each piece before it runs and does not review each tool call separately. Values computed at run time are invisible to it. If the code searches the project and edits a path taken from the search output, the classifier never sees that path. Calls that you must control therefore need permission rules or hooks. Some calls can still prompt in auto mode, for example calls in code that you approved yourself after the classifier blocked repeatedly.

The other permission modes work call by call. Any tool call in the code that would prompt you in that mode prompts you.

Your answer at such a prompt affects the rest of the code. For prompts that aren't labeled as coming from a subagent, **No** without a comment, or `Esc`, stops the code, and changes from calls that already finished remain. **No** with a comment refuses that one call, and the code can carry on with its other calls.